**Getting Kubernetes Secrets to the self-hosted Agent Proxy**

A Secret mounted into a pod through `subPath` doesn't update. For that reason, when Claude Code's self-hosted Agent Proxy runs in Kubernetes and reads a credential from a file, the Secret is mounted as an entire volume, read-only. The proxy's secrets file calls this a `file:` value. The other route uses `secretKeyRef`, which supplies what the secrets file calls an `env:` value. In a cluster, the root script for other secret managers isn't what refreshes the Secret; a sync of your own takes its place.